Two API keys have to be in the environment before the Promptfoo evaluation of Anthropic's claude-cookbooks Retrieval Augmented Generation (RAG) cookbook is started. This step comes ahead of running either evaluation command from the `evaluation` directory. Each key goes into its own environment variable, with the placeholder `YOUR_API_KEY` replaced by the actual value:

```
export ANTHROPIC_API_KEY=YOUR_API_KEY
export VOYAGE_API_KEY=YOUR_API_KEY
```

The required variable names are thus `ANTHROPIC_API_KEY` and `VOYAGE_API_KEY`.